**Which MCP method and notification names belong to Events**

An author who adds methods or notifications to a Model Context Protocol (MCP) server or extension needs to know which names are already claimed. The Events extension, which lets a client subscribe to upstream happenings such as a GitHub push, holds two namespaces. Method names that begin with `events/` belong to it, and so do notification names that begin with `notifications/events/`. Both reservations come from SEP-3415, the Final-status Events proposal dated 2026-10-05, which is preserved as a historical record of the accepted design.